Lena edits a podcast network's website and had Claude write show notes for 200 episodes in one bulk job. She opened the downloaded file, found IDs and status words, and is unsure where in each line the actual answer sits.

For a Claude API Message Batch, each line of the `.jsonl` results file has a `result` object. When its `type` is `"succeeded"`, it is a `MessageBatchSucceededResult`, and the output is in its `message` field, which holds a `Message` object. The path to Claude's output is therefore `result.message`. Lena's Python script collects those objects by request ID:

```python
import json

notes = {}
with open("results.jsonl") as f:
    for line in f:
        item = json.loads(line)
        if item["result"]["type"] == "succeeded":
            notes[item["custom_id"]] = item["result"]["message"]
```